Choir directors use an arranging assistant that moves between Claude Sonnet 5.5 for transposing parts and Claude Opus 5.5 for reharmonizing. Each model needs different guidance, and the developer's first idea is to swap the top-level `system` prompt.

Swapping it would be a prefix break on the Claude API, invalidating `thinking` blocks minted under the earlier text. Keep `system` shared and append a `role: "system"` message at the switch, worded to say that these instructions replace the last model's. The same method carries anything else that must change mid-conversation, because appending leaves earlier content untouched.

There is one exception. Inside a tool loop, Claude Sonnet 5.5 can ignore such messages. If the assistant switches models there, say between score-lookup calls, put each model's instructions, labeled by model, in the shared `system` prompt instead.